**Q: Will `@zoom/rtms` run on Node 18? Install command?**

Node.js 18 is below the stated requirement. According to the SDK Quickstart in the RTMS skill of the partner-built Zoom plugin for Claude (anthropics/knowledge-work-plugins repository), the setup requires Node.js 20.3.0 or later, and Node.js 24 LTS is the recommended version. Upgrade the runtime first, then install the official Zoom RTMS SDK together with Express:

```bash
# Requires Node.js 20.3.0+ (24 LTS recommended)
npm install @zoom/rtms express
```

That single command brings in both packages: `@zoom/rtms`, which receives Zoom RTMS media such as audio and transcripts, and `express`, which the quickstart uses in its Express webhook handler example.